An AI security server that needs a file's actual bytes for its Inference hooks verdict has to be ready for large requests: bodies can reach 64 MiB, unless the Claude Enterprise organization reduces **Largest file size (MB)** until its file frames (verdict requests about files) fit. Where the upload route is able to send it, the server receives the entire file, possibly with parts hidden in the app. This beta behavior starts disabled and requires **Check files** to be on. The switch that enables it is **Send file content**.